**Why hasn't my PowerPoint chart changed while Claude is still working?**

*I asked Claude to take the latest figures from my Excel model and update a chart in my deck. I flipped over to PowerPoint straight away and nothing's different. Shouldn't both files update at once?*

Not necessarily. When working across Microsoft 365 apps with the Claude for M365 add-ins for Excel, PowerPoint, Word, and Outlook, Claude handles open files in sequence, so it may not have reached the presentation yet. Let Claude finish its current action, then look at the target file, which here is the deck. If the chart still shows the old numbers after that, you may need to ask Claude to refresh or re-read the file.